An insurance-claims summarizer was prototyped on the Claude API, and production will run on Microsoft Foundry. The prototype resends refused requests to a second model and recovers most of the re-caching cost. The tech lead's migration checklist asks whether the beta header needs changing.

It doesn't. The saving comes from fallback credit, a beta Messages API feature in which the retry carries the refusal's `fallback_credit_token`. Microsoft Foundry has the same four header options for it as the Claude API, and a request can carry any one of them:

- `fallback-credit-2026-07-01`
- `server-side-fallback-2026-07-01`
- `fallback-credit-2026-06-01`
- `server-side-fallback-2026-06-01`

The checklist does need a line about models. Microsoft Foundry (hosted on Anthropic) shares the Claude API's model list, while Microsoft Foundry (hosted on Azure) lists only Claude Opus 5.5, Claude Opus 5, Claude Sonnet 5.6 and Claude Sonnet 5.5.